`audience` belongs in the `match` block of every Anthropic federation rule for SPIFFE workloads. With the same value configured in spiffe-helper or in the Workload API call, Anthropic rejects JWT-SVIDs (signed SPIFFE tokens) that were issued for other relying parties. A rule that omits it accepts tokens issued for any audience, including those the workload requested for unrelated relying parties.

```json
"match": {
  "subject_prefix": "spiffe://prod.example.com/ns/inference/sa/worker",
  "audience": "https://api.anthropic.com"
}
```